**Dictated words left unsent in the Claude Code VS Code extension**

Suppose you are speaking a prompt in the Claude Code VS Code extension and the audio from your microphone cuts out partway through. The text transcribed up to that point is not lost: it remains in the prompt box, and the extension does not submit it. Another click on the microphone button starts a new attempt. The message that the extension shows for this case is `Dictation error: The microphone stopped sending audio`.